**Our MCP server's team keeps shipping new tools. How do I set up permissions in Managed Agents so a new one doesn't run unreviewed?**

Use the MCP toolset's two levels. In Claude Managed Agents (beta), set the permission policy in `default_config` to `always_ask`. A tool the server adds later, or any tool lacking its own policy, then waits for approval.

Give the tools you already know individual policies in the toolset's `configs`. Read-only tools get `auto`, where the server evaluates each call. Tools that change data get `auto` too, except those whose changes outside the sandbox you can't undo, which should be `always_ask`. The default is named `defaultConfig` in the Java and PHP SDKs and `DefaultConfig` in C# and Go.